An engineering manager named Carol has two new graduates starting soon. She fears that if they use Claude Code from day one, they will ship edits to files they do not understand and never build their skills.

Anthropic's Claude Code champion kit answers that Claude Code, used well, is an effective explainer. Junior engineers should be encouraged to ask Claude to explain a file and its call sites, the places from which it is called, before they ask it to change anything. Carol can see this for herself by running the following prompt together with a graduate, replacing `@file` with an @-mention of a real file:

```
Explain @file and where it is called from
```

The graduate reads the explanation first and requests a change afterwards.